# Where to look: finding out what the computer-use-best-practices agent did

The macOS agent in Anthropic's computer-use-best-practices quickstart (claude-quickstarts repository) exposes its activity in the terminal, on disk and in a viewer. The right place depends on the question. The agent acts on the real machine without safeguards, so its README strongly discourages running it outside a virtual machine.

**To see what is happening now, watch the terminal.** The model's response streams live, and color marks the kind of output. Dim gray is thinking, normal weight is assistant text, and cyan is a tool call. Yellow is the result after the loop has run that tool on the machine, for instance by taking a screenshot, moving the mouse, typing or launching an app.

```
→ computer({"action": "screenshot"})
← computer: [image 105KB]
```

**To see how many tokens a turn used, read the `[usage]` line.** This dim line lists `in`, `cache_read` and `out` token counts for the turn, then prompt-cache efficiency as `cache_eff`, then a time in seconds.

**To get the raw record, open `runs/<timestamp>/`.** That directory holds a JSONL transcript of everything the agent sent or received, along with the screenshots as JPEG files.

**To review a finished run, start the trajectory viewer.**

```bash
python -m streamlit run dev_ui/trajectory_viewer/app.py
```

Runs appear in the sidebar with the newest at the top. Selecting one renders it as a chat transcript containing user messages, assistant thinking that can be collapsed, and assistant text. Each tool call is a code block, and each tool result is an expanded panel with its text output and inline screenshot. According to the README, this is the easiest way to inspect what the model actually saw and decided after the fact.